Swapping in another key or detaching the current one is not possible after an organization attaches its own encryption key to protect data that Claude stores. The choice of key therefore has to be settled before the attach step. This restriction is one of the commitments that come with customer-managed encryption keys (CMEK), where Anthropic encrypts certain data at rest with a key held in the customer's cloud key service.